Enterprise Frontier Safeguards (EFS), which Anthropic offers in beta, has a platform limit for companies that hold a Business Associate Agreement (BAA) with Anthropic. For those companies, EFS is not currently available on two platforms: Claude Models on Google Cloud (Google managed) and Amazon Bedrock. The restriction is stated for the case where a BAA is in place.